**Telling an MCP server how long a webhook subscriber expects to stay**

A client knows best how long it will be around, so the MCP Events Extension (SEP-3415, created 2026-10-05) lets it suggest a lifetime when it registers a webhook. Minutes suit a brief session, while a long-lived tenant with many subscriptions can ask for days or longer and avoid refreshing on a cadence the server invented. The suggestion is an integer count of milliseconds named `ttlMs`, sent with `events/subscribe`. Leaving it out accepts the server default, which differs from sending an explicit `null`, the request for a subscription that never expires.

```jsonc
"ttlMs": null
```